When old conversations crowd the list of sessions in the Claude Code CLI, you can hide individual ones and recover them later. First check the keyboard hints in the session picker (opened by `/resume` or a bare `claude --resume`), because hiding works only if `ctrl+e` is listed there. If it is, `Ctrl+E` on the highlighted row takes that session out of view. Getting it back needs two keys: `Ctrl+S` reveals the hidden sessions, and `Ctrl+E` on the highlighted one returns it. Claude Code calls this archiving a session.